**Q: I expected `file` in the Claude API's Get Eligibility List response to be a filename string or the organizations themselves. What is it really?**

In the endpoint's example response, `file` is an object that describes the file for that list version. It carries two values, a `sha256` hash and a `size_bytes` size:

```json
"file": {
  "sha256": "9f86d081884c7d659a2feaa0c55ad015a3bf4f1b2b0b822cd15d6c15b0f00a08",
  "size_bytes": 5641440
}
```

Each eligibility list version is one complete file that never changes, covering the organizations Anthropic has determined meet the definition in one of its policies. The response comes from the beta endpoint `GET /v1/user_profiles/eligibility_lists/{eligibility_list_id}`, which is limited to platforms that Anthropic has approved for this.